Having a classifier, rather than the person running the command, review what Claude does is one of the session-wide permission baselines that Claude Code offers. It is available in non-interactive runs started with `claude -p`, and the classifier takes over the review of most actions, though not every one. This baseline is called auto mode, and you select it by adding `--permission-mode auto` to the command:

```bash
claude -p "Find and fix the bug in auth.py" --permission-mode auto
```